# Questions and Answers: Plugins and Skills in Claude Code 2.1.6 to 2.1.19

**How can a marketplace entry install one exact version of a plugin?**
Claude Code 2.1.14 added support for pinning plugins to specific git commit SHAs. A SHA identifies a single commit, and the pin allows a marketplace entry to install an exact version.

**Is there a quick way to find an installed plugin?**
Yes. The installed plugins list gained search in 2.1.14, and typing filters it by name or description.

**What did VS Code users get for plugins?**
Version 2.1.10 added an install count display to plugin listings and a trust warning when installing plugins. Native plugin management support followed in 2.1.16.

**Which other VS Code features arrived in the same span?**
A `/usage` command showing current plan usage came in 2.1.14. Version 2.1.16 let OAuth users browse remote Claude sessions in the Sessions dialog and resume them. Version 2.1.19 enabled session forking and rewind for all users.

**Can skills be stored below the project root?**
Version 2.1.6 added automatic discovery of skills in nested `.claude/skills` directories, which takes place when working with files in subdirectories.

**Does every skill require approval?**
Not after 2.1.19. That release changed skills without additional permissions or hooks to be allowed without requiring approval. The change named only skills that lack both.